**Q: Our back office has a backlog of contracts in PDF form, and my script currently loops over them and calls Claude one at a time. Is there a feature meant for bulk document work?**

Yes: the Message Batches API. It is the route for processing PDFs at high volume with Claude, because one call can carry many PDF requests. You build a list in which every entry is its own request, holding a PDF document block and a prompt, and you submit the whole list together. In the Python SDK, that submission goes through `client.messages.batches.create(requests=[...])`. One thing changes compared with your loop: batches are processed asynchronously, so your script submits the work, checks on progress, and collects the results after processing has ended.